A site reliability engineer hears that an incident-summary agent on Claude Managed Agents feels sluggish. The agent runs shell commands and also calls tools on two MCP servers, and she needs to know which kind of call eats the time.

The Claude API's OpenTelemetry spans separate them by name. `anthropic.tool_use <name>`, for example `anthropic.tool_use bash`, is a tool from the prebuilt toolset (`agent_toolset_20260401`: bash, file read/write/edit and search tools) that the API ran in the environment, the container where the agent's tools execute. `anthropic.mcp_tool_use <name>` is an MCP tool, and it carries `anthropic.mcp.server.name`.

She compares durations across the two span names, then breaks the MCP spans down by `anthropic.mcp.server.name` to find the slower server. These spans never pass through her process. They arrive once an organization admin adds a telemetry destination in the Console, they are in beta, and they exist on the Claude API only.